# Worked example: Claude Desktop on an arm64 KDE Plasma laptop

This example follows the Claude desktop app for Linux (beta) from installation to removal on a Debian 12 laptop with the KDE Plasma desktop.

**The wrong package.** Priya copies a Claude Desktop `.deb` from a colleague's x86_64 machine. Apt stops with unmet dependencies, and each missing one is marked `not installable` with an `:amd64` suffix. That pattern, with either `:amd64` or `:arm64` on all the missing dependencies, shows a package built for a different architecture than the machine's. She checks:

```bash
dpkg --print-architecture
```

It prints `arm64`. She could download the matching `.deb`. She chooses to add Anthropic's apt repository herself and install from it, since that route selects the package for her architecture.

**The sign-in notice.** At launch the app displays "Your sign-in won't be saved on this device". Claude Desktop saves sign-ins in the desktop's keyring, and KDE Wallet, the keyring that comes with Plasma, works on her laptop. GNOME Keyring is installed too, however, and the two conflict. She removes the extra one:

```bash
sudo apt remove gnome-keyring
```

This fix requires restarting the computer. Afterward she opens the app, signs in, quits, and relaunches to confirm that the sign-in persisted.

**Removal.** Months later she uninstalls the app:

```bash
sudo apt remove claude-desktop
```

Removing the package clears the repository entry and signing key that the package registered. Priya created the repository entry by hand, so she deletes it separately:

```bash
sudo rm /etc/apt/sources.list.d/claude-desktop.list
```